Model inference and Anthropic's processing of your data do not move when you choose a location for your Sealed Safety Data bucket; only the storage of the bucket's objects follows that choice. The choice is also permanent for the bucket. For customer-owned storage on Amazon S3 in the Enterprise Frontier Safeguards beta, seven AWS regions are available for the bucket and its KMS key: `ap-northeast-1`, `ap-southeast-2`, `eu-central-1`, `eu-west-1`, `us-east-2`, `us-west-2`, and the recommended `us-east-1`.